"Unity Common Issues", the Unity troubleshooting guide in the Video SDK skill of the Zoom plugin for Claude, has an entry headed "Join/session event issues". It tells the developer of a Zoom Video SDK Unity app to verify two things: that the token is valid, and the order in which the Unity wrapper's events are bound. It also says to ensure that the Unity scene lifecycle does not drop active handlers. The plugin lives under `partner-built/zoom-plugin` in Anthropic's `knowledge-work-plugins` GitHub repository.